**Beta Features on Claude Platform, Illustrated by Context Editing**

Some capabilities of Claude Platform can be used before they join the standard API. The mechanism is the beta header: a value sent with a request that opens access to experimental features and new model capabilities. Context editing makes a convenient case study, because its status is the same everywhere it appears.

Context editing selectively clears content from a conversation's history as that history grows. Its two server-side strategies are tool result clearing (`clear_tool_uses_20250919`) and thinking block clearing (`clear_thinking_20251015`), both applied before the prompt reaches Claude. A request that uses them goes through the Messages API and must carry this beta header value:

```text
context-management-2025-06-27
```

Choosing a different model does not change the status. The Messages API offers context editing for all models, and the feature is in beta on each of them. A request to `claude-opus-5-6` and a request to `claude-haiku-4-5-20251001` are both using a beta feature, and both need the header.

Choosing a different platform does not change it either. Context editing is offered in beta through the Messages API on seven platforms:

1. Claude API
2. Amazon Bedrock
3. Amazon Bedrock (bedrock-runtime)
4. Claude Platform on AWS
5. Claude Models on Google Cloud (Anthropic managed)
6. Claude Models on Google Cloud (Google managed)
7. Microsoft Foundry

A developer planning a move from, say, Microsoft Foundry to Claude Platform on AWS will therefore find context editing on both sides, marked beta on both.